**Briefing for Enterprise admins: questions about Claude in Chrome**

*What did Anthropic announce?*
Anthropic said in its claude.com changelog that Claude in Chrome, its product for using Claude in the Chrome browser, was out of beta and generally available. The availability extended to every paid Claude plan.

*Who decides whether an organization has it?*
On Enterprise, the admins do. In Anthropic's words, "Enterprise admins control whether Claude in Chrome is on for their organization."

*What kind of work can people give it?*
A user can assign Claude a task with several steps that spans multiple browser tabs. The conversation is not confined to the browser, since it can be carried on in three Claude apps: desktop, mobile, and web.

*Which safety mechanisms did Anthropic describe?*
It named two, and each looks at something different.

- A safety classifier validates each browser action before that action is performed. A classifier here is an automated check applied to what Claude is about to do.
- Separate probes screen web content for prompt injection. Prompt injection refers to instructions hidden in content, such as a web page, in an attempt to redirect an AI model's behavior.

*Are the probes part of the classifier?*
Anthropic described the probes as separate. The classifier deals with actions before they are carried out, and the probes deal with web content.